mcp-atlassian is an MCP (Model Context Protocol) server that allows Claude to access two services: Confluence and Jira. MCP servers connect to Claude Code through its built-in MCP client and add integrations beyond Claude's built-in capabilities. A typical use of a Jira server in a development workflow is reading the requirements of a ticket.